**Finding out what was skipped in a Claude Science migration**

Team and Enterprise members who want their allowed websites back after moving from the Claude Science app need their admin to add them, working from a copied list or from the downloadable full report. That report comes from the final screen of the add process, which also names the skills, Specialists and large files that were skipped. Pro, Max and Ultra users see one more thing there: an **Add** button that restores some custom connectors without retyping.